**How Jamf approached employees who doubted Claude**

Jamf, the Apple device management and security company, launched Claude Enterprise company-wide with an internal campaign called "Work on What Matters." The steps below are drawn from what Anthropic's case study reports about skeptical employees there. They describe one company's experience, and the case study does not name the Claude model version involved.

1. **Sort the audience by readiness.** Jamf's campaign uses a four-persona framework, so that employees get a message suited to how ready they are to adopt the tool.

2. **Keep the request to skeptics small.** For this group Jamf chose deliberately low-stakes wording: "You don't have to overhaul anything. Just try automating one thing you'd rather not do."

3. **Let people watch a colleague draft communications.** Drafting was the trigger that most often converted skeptics at Jamf. Their worry had been that Claude would turn out generic text. Seeing a coworker produce a strong first draft, one that could be refined in minutes where the work would otherwise take hours, changed their position.

4. **Show document-heavy roles a long document being handled.** Heavy document loads ranked a close second as a trigger. Among employees responsible for compliance reviews or policy research, the conversation shifted quickly once they saw Claude process a 40-page document in seconds.

Both of the leading triggers involved an employee seeing Claude used on a familiar kind of work, either a piece of writing or a large reading load.